**Our onboarding script fails on a handful of early customers because the access token field is empty. Bug on our side?**

Check which scope those customers approved when they linked. In Linked billing, part of Claude Platform OAuth (a Beta Service whose endpoints and behavior can change), a linked customer normally comes with a credential of their own: an OAuth access token that can bill only that customer. The exception is a customer who approved only the deprecated scope. That customer has no access token of their own, so an empty field for them is expected. Any code that calls Claude with per-customer tokens, such as a single-tenant deployment, has nothing to send for them and needs to handle that case.